Someone who spends the day in browser tabs may want Claude to help on those pages directly, reading their content, clicking through them and moving between sites while the person works alongside. The product for that job is Claude in Chrome, which brings Claude into the Chrome browser where the work is already happening. Reading, clicking and navigating websites are its three basic abilities.